**Retrieving a vault on Claude Platform on AWS**

*We're on Claude Platform on AWS. Do I still hit `api.anthropic.com` with a bearer API key to fetch a Managed Agents vault?*

On AWS both the host and the authentication differ. The beta Retrieve a Vault request goes to `https://aws-external-anthropic.$AWS_REGION.api.aws/v1/vaults/$VAULT_ID`, and curl signs it with your AWS credentials using SigV4:

```bash
curl https://aws-external-anthropic.$AWS_REGION.api.aws/v1/vaults/$VAULT_ID \
    -H 'anthropic-version: 2026-10-21' \
    -H 'anthropic-beta: managed-agents-2026-04-01' \
    --aws-sigv4 "aws:amz:$AWS_REGION:aws-external-anthropic" \
    --user "$AWS_ACCESS_KEY_ID:$AWS_SECRET_ACCESS_KEY" \
    -H "x-amz-security-token: $AWS_SESSION_TOKEN" \
    -H "anthropic-workspace-id: $ANTHROPIC_AWS_WORKSPACE_ID"
```

Your region appears twice, once in the hostname and once in the `--aws-sigv4` value. The `--user` flag joins the access key ID and secret access key with a colon. The path after the host, `/v1/vaults/{vault_id}`, matches the direct Claude API.